Seeing `Cannot add MCP server: your organization's managed settings allow only MCP servers that plugins provide` after running `claude mcp add` in Claude Code means the organization's managed settings allow only plugin-provided MCP servers, so one added by hand is refused. The cause is the `strictPluginOnlyCustomization` setting. It triggers this message in two forms: set to `true`, or set to a list that has `mcp` among its items.